An ERP administrator is helping connect a plant's Infor M3 system and wants an example of how setup reports which requests to M3 came back with data.

The Claude for Manufacturing plugin records this on the Calls line of the M3 version of the plant profile's ERP scope. The sample in the `onboarding` skill's `erp-scope.md` lists seven M3 calls as answering (MMS200MI, MMS060MI, PMS100MI, OIS100MI head, MWS411MI, PPS200MI and CRS620MI) and marks two as not used:

```markdown
- **Calls:** MMS200MI, MMS060MI, PMS100MI, OIS100MI head, MWS411MI, PPS200MI,
  CRS620MI - answer. MMS200MI_GetItmPrice, OIS100MI_SearchQuotation - not used
```

Her plant's line comes from its own check. Each call is tried once with a narrow filter and reported as answers, empty or fails. "Record does not exist" counts as empty, and a call that fails is reported with its error and marked **not checked**.